# Lesson: matching each MCP tunnel certificate fault to its repair

When the proxy of a Claude Enterprise MCP tunnel writes `tls handshake failed` for each request, Anthropic is rejecting its certificate. Two objects are involved: the server certificate that the proxy uses, and the certificate authority (CA) registered on the tunnel. The four possible causes divide among the CA, the server certificate, and the route name. Check all of them. The lesson covers research preview tunnels in claude.ai only on release 3.0.0 or later.

## The CA isn't active on the tunnel

Print the CA fingerprint and hold it against **Certificates** on the tunnel's page, which an Owner or Primary Owner opens from **Organization settings > Tunnels** in claude.ai. The repair depends on the CA's history. For your own CA that nobody ever added, ask an Owner to add it. For a CA that was revoked or has expired, replace the tunnel's CA.

## The server certificate

Two causes sit here. The certificate may have expired, which has its own procedure for a certificate that expired or didn't renew. Or a certificate that you supply may miss a requirement. In that case, check it, then renew it with one that passes.

## The route name

A route called `team_wiki` contains an underscore, which a wildcard certificate doesn't cover. The repair has three steps, in this order:

1. Rename the route with hyphens, to `team-wiki`.
2. Apply the change.
3. Add the connector with the new URL, since the URL follows the route name.